Update Bundle, Update Bundle Plugins and Update Bundle Repositories are three Claude Tag endpoints in Anthropic's beta organization API that share two rules. First, the later of two updates wins. Second, some Bundles are managed in claude.ai, and an update of one of them returns 400.

```
POST /v1/organizations/claude_tag/bundles/{bundle_id}
POST /v1/organizations/claude_tag/bundles/{bundle_id}/plugins
POST /v1/organizations/claude_tag/bundles/{bundle_id}/repositories
```